Walking an agent's versions in Claude Managed Agents raises three questions for a Go loop: whether to keep going, which version is in hand, and whether anything failed along the way. The iterator from `client.Beta.Agents.Versions.ListAutoPaging`, in the beta namespace of the Anthropic Go SDK, has one method for each. Continuing is decided by `iter.Next()`, the version in hand comes from `iter.Current()`, and the failure check, placed once below the closing brace of the loop, is `iter.Err()`.

```go
iter := client.Beta.Agents.Versions.ListAutoPaging(ctx, agent.ID, anthropic.BetaAgentVersionListParams{})
for iter.Next() {
    v := iter.Current()
    fmt.Println(v.Version, v.UpdatedAt.Format(time.RFC3339))
}
if err := iter.Err(); err != nil {
    panic(err)
}
```